`"eager_input_streaming": True` in a tool definition enables fine-grained tool streaming in the Claude API Python SDK. Fragments appear as `partial_json` on `input_json` events, and `stream.get_final_message()` afterward exposes the complete input as `block.input` on `tool_use` blocks. This example uses `claude-opus-5-6`:

```python
client = anthropic.Anthropic()

with client.messages.stream(
    max_tokens=65536,
    model="claude-opus-5-6",
    tools=[{
        "name": "make_file",
        "description": "Write text to a file",
        "eager_input_streaming": True,
        "input_schema": {
            "type": "object",
            "properties": {
                "filename": {"type": "string"},
                "lines_of_text": {"type": "array"},
            },
            "required": ["filename", "lines_of_text"],
        },
    }],
    messages=[{"role": "user", "content": "Can you write a long poem and make a file called poem.txt?"}],
) as stream:
    for event in stream:
        if event.type == "input_json":
            print(event.partial_json, end="", flush=True)
    final_message = stream.get_final_message()

for block in final_message.content:
    if block.type == "tool_use":
        print(block.input)
```